An open-source maintainer has tried out his documentation agent and watched it stumble on a few inputs. He is tempted to rewrite everything, but he would rather have a method.

Plugin-dev, the toolkit for building Claude Code plugins, gives one in its system prompt design guide. After testing an agent, the author improves its system prompt, the instructions that define its behavior, in five steps:

1. Identify where it struggled
2. Add missing guidance to system prompt
3. Clarify ambiguous instructions
4. Add process steps for edge cases
5. Re-test

The changes are driven by the test results. He writes down the inputs where the agent struggled, adds the guidance that was absent, rewords an instruction that could be read two ways, inserts process steps for the unusual cases, and then tests the agent again.